Sana is writing a terminal widget that announces each item an agent finishes. She caches the previous checklist herself so she can spot changes, and the cache keeps drifting.

The `TodoWrite` tool in the TypeScript Agent SDK makes the cache unnecessary. Its `TodoWriteOutput` contains `oldTodos`, the previous task list, and `newTodos`, the updated one. Every item has `content`, `activeForm` and a `status` of `"pending"`, `"in_progress"` or `"completed"`.

```typescript
function justFinished(out: TodoWriteOutput) {
  return out.newTodos.filter(
    (n) =>
      n.status === "completed" &&
      !out.oldTodos.some((o) => o.content === n.content && o.status === "completed")
  );
}
```

Claude Code provides `TodoWrite` in place of the four Task tools when `CLAUDE_CODE_ENABLE_TASKS=0` is set. From SDK v0.3.268 (Claude Code v2.1.268), it is available by default only on Claude Opus 4.7, Claude Sonnet 4.6, Claude Haiku 4.5 and earlier models; other models need an opt-in.